**Briefing Note for Peer Tutors: Advising Students on Claude for Education**

Claude for Education is the way students reach Claude through an account sponsored by their university. Tutors who are asked what it is good for can describe five areas of academic use.

- **Research assistance:** producing research questions from a topic, helping analyze academic papers, spotting gaps in a literature review and proposing methodological approaches.
- **Writing support:** outlining papers and essays, commenting on drafts, helping with citations and bibliographies, and suggesting clearer wording or structure.
- **Study aid:** writing practice questions, explaining difficult concepts in simpler terms, generating study guides and flashcards, and walking through problem-solving step by step.
- **Productivity:** condensing notes, making to-do lists and study schedules, drafting emails to professors or classmates, and outlining presentations.
- **Creative work:** brainstorming project ideas, developing characters or storylines, giving feedback on creative writing, and supplying metaphors or analogies for concepts.

One limit covers all five areas. Students must follow their university's academic integrity policies, and Claude should not be used to complete assignments that a student is expected to do independently. Asking Claude to explain a statistical method or to create practice questions about it helps a student understand the material. Having Claude complete a problem set that was assigned as independent work falls outside appropriate use.

Tutors shouldn't assume that every campus has the same setup. Each university may have customized certain features or applied specific policies, so questions about institution-specific guidelines belong with the university's IT department.